AgentMail's connector for Claude includes five tools for managing agent inboxes. `create_inbox` makes a new inbox, `list_inboxes` lists the inboxes that exist, `get_inbox` fetches one of them, `update_inbox` changes it, and `delete_inbox` removes it. Together they cover the connector's inbox capability, which AgentMail summarizes as creating, listing, getting, updating and deleting agent inboxes over MCP.